A Claude Opus 5.5 advisor, offered through the advisor tool to an executor (the model answering the question), went unused in Anthropic's GPQA Diamond runs of October 7, 2026. The tool was added with no prompt asking for consultations, and across the 198 questions neither Claude Haiku 5.5 nor Claude Sonnet 5.5 called it once. Scores edged up 0.5 points for Claude Haiku 5.5 and 1.0 points for Claude Sonnet 5.5 compared with each model alone. Both differences were within run-to-run noise.